Custom mounts need a second edit when agent identity is enabled on a Docker Compose stack of self-hosted Claude Managed Agents. Supplying the token signing key involves removing `volumes: *server_mounts` from the `cma-server` service in `docker-compose.yml` and activating the commented `volumes:` block underneath. Because `cma-server` no longer reads the shared list afterward, earlier changes to it must be made in that block too. The list to check for such changes is `x-server-mounts`.